Dana runs online workshops and has hired a developer to build a Zoom app. She wants a small caption strip on her own video, and she worries that the app will rearrange the whole meeting for her attendees.

The answer depends on which mode of the Zoom Apps Layers API the app uses. The camera mode example in the zoom-apps-sdk skill of the partner-built Zoom plugin for Claude, kept in the anthropics/knowledge-work-plugins repository, separates the two modes by scope. Immersive mode takes control of the entire meeting view. Camera mode touches only the individual user's camera feed and overlays content on that video. Dana's strip belongs in camera mode, which the developer starts with this call:

```javascript
await zoomSdk.runRenderingContext({ view: 'camera' });
```

When she wants the overlay gone, the app leaves camera mode with `await zoomSdk.closeRenderingContext();`.